Priyanka is chasing a bug report against the Claude Agent SDK for Python. She suspects the problem depends on which release of the Claude Code CLI is packed inside the package, so she wants a local build that carries one exact CLI release. She also wants to choose the version of the build itself.

The repository's build script, `scripts/build_wheel.py`, has a flag for each of these. `--version` builds with a specific version, and `--cli-version` builds with a specific Claude Code CLI version:

```bash
# Build with specific version
python scripts/build_wheel.py --version 0.1.4

# Build with specific CLI version
python scripts/build_wheel.py --cli-version 2.0.0
```

For her bug hunt, `--cli-version` is the flag that matters, because it selects the CLI that gets bundled in the wheel. The build dependencies come first, with `pip install build twine`.